The intake summary from the client-intake skill in Anthropic's claude-for-legal legal-clinic plugin ends with a section titled "What this summary does NOT do". It states that the summary does not decide whether the clinic takes the case, which is the student's analysis and the professor's judgment. Cross-practice-area flags, which note issues outside the primary practice area, are likewise left open, each marked "[UNCERTAIN: whether clinic handles this or refers — professor call]".